# The Claude Academy enrollment object

An enrollment is the record that links one member of an organization to one Claude Academy course. The Admin API returns these records from `GET /v1/organizations/academy/enrollments`, which works for Claude Enterprise organizations and takes only optional parameters. The list covers current members and the enrollments of theirs that count toward your organization.

Here is a record for a course that is still under way:

```json
{
  "type": "academy_enrollment",
  "id": "acen_01JABCDEFGHXYZ",
  "actor": {
    "type": "user_actor",
    "user_id": "user_01J3K4L5M6N7P8",
    "email_address": "sam@example.com"
  },
  "course_id": "acco_tk9do23ky8ac",
  "course_title": "Claude Code 101",
  "status": {
    "type": "in_progress"
  },
  "created_at": "2026-10-03T16:20:00Z",
  "updated_at": "2026-10-04T09:12:30.500000Z",
  "badge_issued_at": null
}
```

Every time in the object is in UTC. A member can't hold two enrollments in the same course, so a member and course pair identifies at most one record.

The `actor` object says who enrolled. For a member, its `type` is `user_actor`, and Anthropic can add further types. Two fields belong only to `user_actor`. The first is `user_id`, which matches the ID returned by the Admin API's List members operation. The second is `email_address`, the member's verified address, which is `null` for a member who has none.

Other fields can be `null` too. `course_title` carries the English title, but it is `null` when the course isn't offered to your organization. `badge_issued_at` records when the member received the course's badge and is `null` if they don't have it.

Notice that the example's `status` has no `completed_at` key at all. That field appears only when `status.type` is `completed`, and even then it is `null` if the completion date isn't known.